On a mobile team, several engineers report that Claude Code keeps telling them "this session isn't eligible." Priya, their lead, wants to know where to look first, and she remembers that the company routes all model traffic through an internal relay.

The relay is the likeliest explanation. The notice belongs to Claude Code's auto mode, where a classifier checks actions such as shell commands and network requests before they run. It appears when the server's checks aren't reaching the session, and the most common cause is an LLM gateway or proxy sitting between Claude Code and the API.

Priya should ask her engineers to read the notice closely, because it names the gateway when Claude Code can identify one. If a gateway is the cause, having it pass the server's checks through keeps the notice from appearing in new sessions.